**Getting backslash paths in a Windows plugin hook**

An IT technician named Oona inherited a script that compares folder paths against a list written with backslashes, and she can't easily change it. She calls it from a hook in a Claude Code plugin on Windows machines that have Git Bash installed. There, a shell-form hook runs through Git Bash by default and receives `${CLAUDE_PLUGIN_ROOT}`, the plugin's root path, as `C:/Users/you/...`. Her stopgap swaps the slashes by hand.

Claude Code has two hook forms that keep native Windows paths, so the stopgap can go:

- An exec-form hook, which spawns the process directly with an `args` array.
- A hook that sets the shell to PowerShell:

```json
"shell": "powershell"
```

After Oona switches the hook to either form, her script receives the path with backslashes, as in `C:\Users\you\...`.